**Q: Opus 5.6 and Sonnet 5.6 came out together, so aren't they basically meant for the same work?**

They shared a launch date, December 21, 2026, but Anthropic described different jobs for them.

| Model | ID | Built for |
|---|---|---|
| Claude Opus 5.6 | `claude-opus-5-6` | Long-running agentic coding and knowledge work |
| Claude Sonnet 5.6 | `claude-sonnet-5-6` | Well-scoped coding, agent, and enterprise workloads |

An agent that works through a large codebase over a long session matches the Opus 5.6 description, while a task with clear boundaries matches Sonnet 5.6. One condition comes with Claude Opus 5.6: it requires 30-day data retention unless your organization is eligible to use it with zero data retention (ZDR). Organizations on ZDR or a cloud platform should confirm that they meet this requirement.